The `data` array returned by the Claude Code Analytics API, an Admin API endpoint, contains records that share one layout. Seven dimensions describe the usage: `date`, `actor`, `organization_id`, `customer_type`, `terminal_type`, `subscription_type` and `is_remote`. Three metric groups measure it. `core_metrics` is an object covering sessions, lines of code, commits and pull requests. `tool_actions` is an object of accepted and rejected tool proposals. `model_breakdown` is an array of token counts and estimated costs per Claude model.